A workspace used for nothing but the workshop, a spend limit, and deletion of the key once the event is over: these are the three precautions recommended to organisers who hand one Anthropic API key to a whole room. The reason is that naming resources with each participant's handle only keeps them apart by name, while every holder of the key remains able to read or delete whatever it reaches. The advice appears in the README of "Ship Your First Managed Agent", a workshop in the anthropics/cwc-workshops repository.